A tenant arrives saying the heat has been out for weeks and a paper was taped to her door, and the student on duty needs to know what to ask. Where the clinic has provided no template, the `/legal-clinic:client-intake` skill in Anthropic's legal-clinic plugin (anthropics/claude-for-legal) supplies a default housing intake with five topics.

It starts with the type of housing: private, subsidized or public. Next is what happened, whether a notice received, a lockout, a conditions problem or a deposit dispute. Lease terms and payment history follow. The fourth topic is habitability issues, covering the repairs requested, the landlord's response and any documentation, which is where the broken heat belongs. Last comes timeline urgency: the notice date, and the court date if there is one.